Rewriting a working `ant` CLI command or SDK call as a hand-built HTTP request removes some help that was invisible before. Both tools were sending the API key and a version header on their own. The Admin API expects that header on every Claude Enterprise user-management request, so the hand-built version has to add it. Its name is `anthropic-version`.